A screenwriting tool keeps a full script cached in a conversation with Claude Sonnet 5.5. Writers mostly ask for line tweaks, but sometimes request a rework of the second act. To get deeper work for those turns, the developer starts a separate conversation and resends the script each time.

Per-message effort removes the need. Effort is the level of token spending Claude puts into a response, and per-message effort sets a new level through a `system` message placed inside `messages`. The change keeps the prompt cache, whereas a new top-level `output_config.effort` can invalidate all or part of it.

It works only on models that support it. Claude Sonnet 5.5 does, on supported platforms, using a per-message `output_config`. With `thinking: {"type": "between_tools"}`, a per-message `output_config.effort` at a different level returns a 400 error, so use adaptive thinking, the default.